At a game studio on a Claude Team plan, the technical director, Yuki, wants to pause the web pages that Claude Code publishes from sessions until the team agrees on how to use them. So far she has been messaging each programmer and asking them to switch the feature off in their own settings, and she keeps missing new hires.

Those pages are artifacts, live and interactive pages hosted at private claude.ai URLs, and a single switch covers the whole organization. On Team and Enterprise plans, where artifacts are on by default, an Owner goes to **Organization settings > Artifacts** in claude.ai and uses the **Artifacts** toggle. Yuki, who is an Owner, turns it off to disable artifacts for all members. When the team is ready, she returns to the same toggle and enables them again.